To have something happen automatically when a new form submission arrives, when a schedule comes round, when a webhook fires or when an app event occurs, the Paperform plugin for Claude builds a Stepper workflow that acts on that trigger. Its steps are tested, and it goes live only once the user has confirmed. The skill responsible for this is called build-a-workflow.